**Refusal retry works on plain calls, breaks in my agent loop**

*Same client, same fallback models. Direct Messages calls recover fine, but the loop built on the SDK tool runner doesn't. What's different?*

Message threads are the likely difference. Client-side fallback, the beta SDK middleware that resends a refused Claude Messages API request to the next model in your list, has a known limit: its retry fails on a request that continues a message thread. The SDK tool runner uses message threads by default, so its requests can hit that limit even though your code never asked for threads. A successful test with direct calls that don't continue a thread therefore doesn't show that retries will succeed through the tool runner's default setup.